**Outdated client or missing access?**

An old SDK or `ant` CLI version is the first thing to eliminate when a Usage and Cost Analytics API project report gives trouble, so make sure the latest one is installed if you use either. Should a `400` error still come back, one possible reason is that your organization has no access to project tags. The feature involved, reporting by project and project tag, is in beta under the header `analytics-usage-cost-2026-08-24`.